**Q: I clicked "Switch to Annual" for our Claude Team plan and now I'm looking at a screen with a total on it. I assumed that click was all it took. Are we on yearly billing already?**

Not yet, because one step remains. The screen you're looking at is the confirmation screen, which shows the total cost of upgrading your Claude Team plan from monthly to annual billing. To finish the switch, the Owner or Primary Owner making the change clicks "Confirm subscription." The last step is the same if you began on the /upgrade page with "Switch to Annual plan." After you confirm, the annual Team plan starts immediately.